The example driver of the Browser Toolset Quickstart (anthropics/claude-quickstarts) does not handle certain page behaviors. If a page stops answering, including one that opens an alert, confirm or prompt dialog, every later call, `navigate` included, fails after 60 seconds. If a page replaces itself by script before its document is parsed, `navigate` waits for a document that never arrives and gives up after 30 seconds. When a click or a page script starts a navigation, the next read can fail once or read the old page, and the model reads again or waits.